**Is there an Anthropic course on using AI for research, and how long does it take? I'd also like to know whether I get a badge at the end.**

Claude Academy has a course called AI Fluency for Scientists, which is currently labeled beta. It is a structured program that teaches scientists how to approach their work in an AI-fluent way. The course contains 40 lessons and takes about 3 hours in total. It awards no completion badge, so finishing it will not give you one. Its intended audience is working scientists in the life sciences, and most of the lessons are hands-on exercises that you carry out in Claude.